**Once a note is in KoalaFix it's there permanently, isn't it? I heard you can only retire things.**

Retiring is one option, but permanent removal exists too. Both go through `settle`, one of the ten tools in KoalaFix, the shared team memory connector in the Claude marketplace. The tool covers five actions: retire a note, dismiss an item, undo, resolve a disagreement, or erase a note for good. Retiring and erasing are therefore separate choices, and erasing is the one described as final. The same tool is what a person uses when teammates disagree about a value and the disagreement needs resolving.